**Q: I've inherited a warehouse from another team and need to work out what feeds what. What procedure does the `/explore-data` skill lay out for that?**

For an unfamiliar data environment, the `/explore-data` skill in Anthropic's Data Analyst plugin maps lineage and dependencies, that is, which tables feed which, in five steps:

1. Start with the "output" tables, the ones that reports or dashboards consume.
2. Trace upstream to find the tables that feed into them.
3. Identify the raw, staging and mart layers.
4. Map the transformation chain from raw data to analytical tables.
5. Note where data is enriched, filtered or aggregated.

The first two steps work backward from what people consume, and the remaining three describe the layers and what happens to the data between them.